`com.anthropic.models.beta.environments` is the Anthropic Java SDK package that contains the classes for creating a Claude Managed Agents environment (beta): `EnvironmentCreateParams`, `BetaCloudConfigParams` and `BetaLimitedNetworkParams`. After `client.beta().environments().create` returns an environment object, calling `environment.id()` on it gives the new environment's ID, a value that begins with the prefix `env_`.

```java
import com.anthropic.models.beta.environments.BetaCloudConfigParams;
import com.anthropic.models.beta.environments.BetaLimitedNetworkParams;
import com.anthropic.models.beta.environments.EnvironmentCreateParams;
```